Not wanting to waste days that were already paid for, Fatima set a calendar reminder for the last day of her tutoring company's billing month. Her idea was to move the company's Claude Team plan to yearly payments only then. She is an Owner of the plan, which is on a monthly subscription.

The reminder isn't needed to protect those days. When a Claude Team plan is switched from monthly to annual billing, any unused time on the previous monthly plan is credited. Fatima can switch partway through the month: she clicks "Switch to Annual" in the Billing settings or "Switch to Annual plan" on the /upgrade page, reviews the total cost on the confirmation screen, and clicks "Confirm subscription". The annual Team plan starts immediately. Owners and Primary Owners can make this change.